An IT manager at a university is asked which staff actually host Zoom calls, how much recording is going on, and what the account is being billed. She expects to need a separate permission for each question.

One classic Zoom OAuth scope, `report:read:admin`, covers all three. A scope is a named permission that an app requests, and this one is described as "View report data" in the classic scopes reference of the Zoom plugin in anthropics/knowledge-work-plugins. Beyond meeting and webinar reports, its associated APIs include:

- Get daily usage report
- Get active or inactive host reports
- Get sign In / sign out activity report
- Get operation logs report
- Get telephone reports
- Get cloud recording usage report
- Get remote support report
- Get upcoming events reports
- Get billing reports
- Get billing invoice reports

The host, cloud recording and billing entries match her three questions.